The ID `claude-mythos-5-2` selects Claude Mythos 5.2 on the Claude API, and access to it is restricted: only verified organizations can use it. Both "mythos" on its own and "mythos 5.2" translate to this ID. An organization that has not been verified sends `claude-fable-5-2`, the ID for Claude Fable 5.2, in its place.